**Q: I expected Anthropic's prompt engineering guide to begin from nothing, yet it reads as if I've already written something. Did I skip a step?**

You read it correctly. The guide takes for granted that you have a first draft prompt that you want to improve, so its starting point comes after the initial writing. If you have no draft, you can generate one with the metaprompt recipe from the Claude Cookbook, which is provided as a prompt generator notebook. The generated prompt then serves as the draft you refine. A draft is just one of three things the guide assumes. The others are clearly defined success criteria for your use case and some ways to test empirically against them.